**What an agent definition no longer controls about its MCP tools**

Credentials, tool names and the future tool list are all managed outside the agent definition when MCP tools are used with Claude Managed Agents on Amazon Bedrock, a beta offering. The definition supplies an ARN where the Claude API version supplies a URL, and the MCP toolset carries a permission policy. That policy also governs any tool added afterward, so an `auto` policy may let a newcomer execute with no approval. The resource behind the ARN, holding the credentials and setting the names, is an Amazon Bedrock AgentCore Gateway.